Two jobs land on the desk of a car-wash chain's developer. The membership assistant must use a tunnel whose ID, starting with `tnl_`, sits in a handover note. A new supplies-ordering bot has no tunnel at all.

The same command handles both. In MCP tunnels on Claude Platform (research preview), `setup init` attaches to an existing tunnel when given its ID through `--tunnel-id` or the `TUNNEL_ID` environment variable. The flag has no default, and omitting the ID creates a new tunnel.

```bash
# attach
docker compose run --rm setup init --api-url "$API_URL" \
  --output dir:/path --tunnel-id tnl_...

# create
docker compose run --rm setup init --api-url "$API_URL" \
  --output dir:/other-path
```

The second bot gets its own destination because of one exception: a tunnel ID already stored in the output is reused on re-runs, even with no ID supplied.